**Failed work items from an unprepared macOS host**

A failed work item, in self-hosted Claude Managed Agents (beta), can come from a Mac that lacks the `/mnt/memory` setup. The work item is what your worker claims in order to run a session. When that session has memory stores attached, the worker must create each store's directory under `/mnt/memory`. If the data volume directory and the `/etc/synthetic.conf` link were never set up, it can't, and it fails the work item. From the outside you see a session that remains idle, with no error event reporting the problem.